A volunteer named Efua maintains the Android app for a community choir that rehearses over video. After another volunteer moved the choir's server, she needed to tell the app where to ask for its token, and she spent twenty minutes searching Zoom Marketplace for the address.

She was looking in the wrong place. In the Video SDK Android reference of the partner-built Zoom plugin (part of Anthropic's knowledge-work-plugins repository), `VIDEO_SDK_TOKEN_ENDPOINT` is a required variable holding the URL from which the Android app fetches its token. Its value comes from "Your backend deployment config". Marketplace supplies the key and secret, while the token is generated server-side, so the fetch address belongs to the developer's own backend.

Efua asks for the new deployment config, takes the token URL from it, and sets `VIDEO_SDK_TOKEN_ENDPOINT` to that value.